**My SDK calls to deployments work, but what must I add in plain HTTP?**

*Chatty question, sorry. I prototyped a Claude Managed Agents scheduled deployment with the SDK and never set any special header. Now I'm porting it to a bare HTTP client and wondering whether the SDK was doing something behind my back.*

It was. Scheduled deployments, which run an agent on a cron schedule, are a beta feature and require the `managed-agents-2026-04-01` beta header. The SDK attaches it automatically for calls under `client.beta.deployments.*` and `client.beta.deployment_runs.*`, which is why you never saw it. Once you build the requests yourself, send it explicitly:

```
anthropic-beta: managed-agents-2026-04-01
```